A product manager named Tobias belongs to two claude.ai organizations and wants his history from one of them inside Claude Desktop on third-party (3P), without downloading anything by hand.

Signing in through the **Import from Claude** wizard handles this. With import turned on by his administrator, he goes to **Settings > Import & export**, clicks **Import…**, and then clicks **Sign in to claude.ai…** in step 1. His browser opens claude.ai, where he signs in if prompted. Because his account belongs to more than one organization, a selector asks him to pick one, and then he clicks **Authorize**. On a Team or Enterprise workspace, an owner must first have enabled member data export. He returns to Claude Desktop and clicks **Fetch export**. The wizard requests an export from claude.ai, downloads it, and displays what it found before he clicks **Continue**.